Local-acting peptides such as cytokines, chemokines and growth factors, aimed at oncology, autoimmunity or regeneration, are put forward as better products for an engineered T cell than GLP-1 (glucagon-like peptide-1), which doesn't leverage a T cell's natural capabilities. The option emerges when a scientist keeps the engineered T cell fixed and leaves the application open, a choice recommended for trainees in immunology or cell engineering labs. It comes from the GLP-1 case study in the Parameter Fixation Strategy, within the scientific-problem-selection skill of Anthropic's Bio-Research plugin.